`app/backend.py` is the backend of the support-desk example in Anthropic's single-agent-loop-kit. It works in memory and is deterministic. As a result, every run sees the same orders, shipments and device logs. The file is part of `app/`, the example's starting system, which serves the made-up company Tamberwick Home with a router and six subagents.